**Tseha and the Problem of Guessed Front-End Code**

Tseha (Tseha.io) is listed in the Claude marketplace under the tagline "Your coding standards, live in Claude." Its listing describes it as the authoritative source of truth for an organization's development standards, delivered directly to Claude so that generated code matches how the team actually builds.

The problem that Tseha's listing identifies is guessing. Component names, props (the inputs that a UI component accepts) and design values are specific to an organization, and the alternative to looking them up is to guess them from training data. According to the listing, Claude instead queries Tseha for live, organization-specific information before writing any code.

Two of the things that Tseha provides show what such a query can return.

The first is the component inventory. A design system is an organization's shared set of UI components and visual values, and Tseha supplies the full list of components in it, with import paths and usage context. It also supplies a complete spec for each component, covering four things: props, variants, examples and anti-patterns, which are the ways of using a component that should be avoided.

The second is a set of development standards. These are the organization's coding conventions, its project structure and its framework-specific rules. Where a component spec describes one piece of the interface, the standards describe how the organization writes and arranges its code more generally.